An embedded systems developer adds Claude Code to his project's Docker development environment, whose base image has no JavaScript runtime. The build halts with `Failed to install Node.js and npm`.

A missing runtime is normally handled for him: the Claude Code Dev Container Feature, which installs Claude Code into a dev container, installs Node.js itself when the base image lacks it. The message means that this automatic install failed. The remedy is to add the Node feature to the `features` block of `.devcontainer/devcontainer.json`, placed above the Claude Code entry:

```json
"features": {
  "ghcr.io/devcontainers/features/node:1": {},
  "ghcr.io/anthropics/devcontainer-features/claude-code:1.0": {}
}
```

He then rebuilds the container, which in VS Code means running **Dev Containers: Rebuild Container** from the Command Palette.